**Joining records to their organization**

To attach an organization's name to a chat, project, session, or Activity Feed record from the Claude Compliance API, match the record's `organization_uuid` against the organization list, with no conversion step. The same string goes wherever a per-organization directory path expects `{org_uuid}`. Both hold one value, such as `91012d09-e48b-438e-a489-1bebfd8fa6f9`: the `uuid` that List organizations returns, which serves as the canonical organization identifier.